**Settlement-communication posture in /demand-intake**

Under its settlement-communication posture question, number 12, the `/demand-intake` skill in Anthropic's claude-for-legal repository tells Claude to research the protections for settlement communications that apply in the forum. In federal court the rule is FRE 408, and elsewhere it is the state equivalent. Claude is then to determine which kind of document the demand letter is: a settlement communication that should be protected, or an assertion of rights that shouldn't be.